Embedded meeting flows, custom real-time session UX and backend orchestration each have their own destination in the partner-built Zoom plugin for Claude. The first goes to `../meeting-sdk/SKILL.md` and the second to `../video-sdk/SKILL.md`. Backend orchestration of events or APIs is handled by chaining with `../rivet-sdk/SKILL.md`, `../oauth/SKILL.md` and `../rest-api/SKILL.md`. These instructions to Claude make up part of the routing guardrail in probe-sdk, the plugin's reference skill for the Zoom Probe SDK.